Reading Bundles and changing them take separate permissions in the Claude Tag API, where a Bundle means a named set of access for Claude in Slack. Code that looks Bundles up needs the scope `read:claude_tag`, while code that makes changes needs `write:claude_tag`. Those scopes belong to an Enterprise Admin API key stored in `ANTHROPIC_API_KEY`. No organization outside Claude Enterprise can use this API, which is a beta feature whose beta header is `experimental-claude-tag-2026-10-21`.